Private is the starting state of every Claude profile whose owner hasn't chosen otherwise. Changing that needs a Pro, Max, or Ultra plan, without which the option may be absent, and isn't possible in all regions. On claude.ai, the route runs from your initials or name at the lower left to "Profile," then to "Private" or "Public," and ends at the Public profile switch. If those two labels are missing and you belong to a Team or Enterprise organization, click the globe icon first, or move to your personal account. Claude profiles are an Ultra plan beta.